**Review questions for React Native code that uses the Zoom Meeting SDK**

These questions check a component against the Provider Hook Pattern, an example file in the React Native Meeting SDK skill of the Zoom plugin for Claude. That partner-built plugin lives under `partner-built/zoom-plugin` in the anthropics/knowledge-work-plugins repository on GitHub, and it helps with choosing a Zoom surface, shaping implementations and debugging failures.

*Where do the provider and the hook come from?* Both come from one package, in a single import line:

```tsx
import { ZoomSDKProvider, useZoom } from '@zoom/meetingsdk-react-native';
```

`ZoomSDKProvider` is the provider, and `useZoom` is the hook.

*How does a component reach the meeting methods?* It calls the hook and stores what comes back, which the example treats as the wrapper:

```tsx
const zoom = useZoom();
```

The example's component, `MeetingActions`, then lists `zoom.joinMeeting`, `zoom.startMeeting` and `zoom.cleanup` as methods reached through that variable.

*Is the approach the same across the code?* The pattern opens with the instruction "Use wrapper context consistently." A reviewer following it would look for components that obtain the wrapper through `useZoom` in the way shown above.

*When can the methods run?* They can run only after provider initialization is complete. If a component could reach `zoom.joinMeeting` or `zoom.startMeeting` while `ZoomSDKProvider` is still initializing, it breaks the example's rule, which forbids calling wrapper methods before that point. The same timing limit holds for `zoom.cleanup`, since it is also a wrapper method.